Two items land on a general counsel's desk in one morning: an angry letter from a supplier demanding payment, and a subpoena. She wonders whether both count as live matters in the team's log.

In the `/matter-intake` skill of the litigation-legal plugin (Anthropic's claude-for-legal repository), a matter's `status` in `_log.yaml` is derived from its `source`, the field recording how the matter arrived. The example row states the mapping:

```yaml
  # status is derived from source:
  #   source: pre-suit-threat | demand-letter           → status: threatened
  #   source: complaint-served | subpoena | regulator-inquiry → status: active
  #   source: internal-report                           → status: threatened (default) or active if formal process has started
```

The supplier's letter is a `demand-letter`, so it is logged as `threatened`. The `subpoena` is logged as `active`. An `internal-report` is the one conditional case: it defaults to `threatened` and becomes `active` if a formal process has started.